Can a given Opus, Sonnet or Haiku model hold its replies or tool inputs to a JSON schema? For Haiku, the answer is yes on Claude Haiku 4.5 and 5.5. For Sonnet, it is yes on the earlier Claude Sonnet 4.6 and on Claude Sonnet 5, 5.5 and 5.6. For Opus, it is yes on the earlier Claude Opus 4.5, 4.6 and 4.7, and on Claude Opus 4.8, 5, 5.5 and 5.6. The Claude API calls this capability structured outputs and exposes it through `output_config.format` and `strict: true`.